The Bain & Company and Anthropic partnership gives clients Claude models combined with Bain's cross-industry experience in business transformation and AI deployment. As described in the August 25, 2026 announcement, Bain's digital teams include more than 1,500 AI, data, analytics, architecture, and engineering experts. These experts work alongside the firm's industry and capability practices.